**Outside writes blocked in Claude Code with no visible cause**

When writes outside the working directories keep failing and your own settings files show no reason, the person who launches or manages the session is the one to ask. There are three possible origins. A host application may supply the setting, `--settings` may supply it, or Claude Code may be unable to read `permissions` in your managed settings, during which it refuses such writes too. The setting in question is `permissions.blockWritesOutsideWorkingDirectories`.